The refreshing service in Claude Platform Linked billing (beta) must never send a used refresh token late, because a repeat more than 30 seconds after first use ends the customer's connection. Run refreshes from one service, one at a time per customer. Give replicas a shared lock, held from reading a customer's stored tokens until the new ones are stored. Disable automatic retries for the refresh request in the HTTP client and in any proxy. Save the new refresh token before using the new access token.